**I searched our Java and C# code for `max_retries` to tune Claude fast mode retries and found nothing. Is the option Python-only?**

It exists outside Python under other spellings. The Anthropic SDKs retry a `429` from fast mode (Claude's `speed: "fast"` option) up to two times by default, and you can raise that number, lower it, or set it to `0` to turn automatic retries off. Look for these names:

| Language | Setting |
| --- | --- |
| Java | `.maxRetries()` |
| C# | `MaxRetries` |
| TypeScript, PHP | `maxRetries` |
| Go | `option.WithMaxRetries()` |
| Rust | `.max_retries()` |
| Python | `max_retries` |

A Python caller can scope the value to one request with `client.with_options(max_retries=0).messages.create(...)`. Be aware that `0` also disables retries for other transient failures, namely overloaded and internal server errors.